`workspace_id` on request params and `default_header` on `ClientBuilder` are the two ways Anthropic's beta Rust SDK for the Claude API identifies a workspace when the API key isn't scoped to one. The setter must be applied to each request's params. The builder sets the `anthropic-workspace-id` header once for the client, but the Admin API refuses that header.

```rust
// per request
let params = params.workspace_id("wrkspc_...");

// per client
let client = anthropic::ClientBuilder::from_env()
    .default_header("anthropic-workspace-id", id)
    .build()?;
```